**`--format` in the MCP Inspector CLI**

`--format` selects how the MCP Inspector CLI prints its output. `--format text` is the default and pretty-prints for human readers. `--format json` emits a single JSON object on stdout with no banners, so the whole output pipes cleanly into another program. The command below, where `<server>` stands for the server target, lists a Model Context Protocol server's tools and extracts their names with `jq`.

```bash
mcp-inspector --cli <server> --method tools/list --format json | jq '.result.tools[].name'
```